Measuring a drawing saved as a PDF, pricing a job from one's own library, and then building and sending the estimate in Assemble are the jobs that one Claude marketplace plugin is listed as doing. That plugin is Assemble Pro, made by Assemble Pro for construction takeoff and estimating. Its marketplace description puts the functions this way: "measure PDF drawings, price jobs from your library, and build and send estimates in Assemble."